**Q: I spent an hour on a weird bug that will probably never happen again. I figure `/revise-claude-md` is meant to record every fix like that. Correct?**

No, that kind of fix is one of the things it tells Claude to leave out. The `/revise-claude-md` command in the claude-md-management plugin, from Anthropic's claude-plugins-official repository, lists three things to avoid when drafting additions to CLAUDE.md, the project memory file:

- Verbose explanations
- Obvious information
- One-off fixes unlikely to recur

Your bug falls under the third item if it is unlikely to come back. The command aims at context that would help future Claude sessions be more effective, and it asks for one line per concept because CLAUDE.md is part of the prompt.